`claude_code_self_hosted_runner_release_calls_total{outcome}` counts a Claude Code self-hosted runner's calls to release a session, by outcome: `released`, `declined` or `failed`. The runner executes cloud sessions on your hosts (public beta on Team and Enterprise plans). For a session waiting at a permission prompt, `claude_code_self_hosted_runner_session_release_refused_seconds{session_id,client_platform}` gives the seconds since the runner's first declined or failed call to release it. Both Prometheus series require Claude Code v2.1.341 or later.